A sports-commentary prototype streams Claude's text from a plain blocking script. It now has to move into a web server built on `async` functions, and the developer expects to rewrite the request.

The request itself stays as it is. Async streaming in the Anthropic Python SDK takes the same `model`, `max_tokens` and `messages` arguments as the synchronous version. Three things change: `messages.stream()` is called on an async client (named `async_client` below), `with` becomes `async with`, and the `for` over `stream.text_stream` becomes `async for`.

```python
async with async_client.messages.stream(
    model="claude-opus-5-6",
    max_tokens=64000,
    messages=[{"role": "user", "content": "Recap the second half"}]
) as stream:
    async for text in stream.text_stream:
        print(text, end="", flush=True)
```

Here `text_stream` yields Claude Opus 5.6's response text piece by piece, just as it does in the synchronous `with client.messages.stream(...) as stream:` form that the prototype started from.